Claude on Amazon Bedrock is Claude served by AWS. Because AWS does the serving, AWS stays the sole data processor. Anthropic says this matters for regulated industries, for strict data residency, and for workloads isolated in a VPC (virtual private cloud). It is among the four paths to running Claude on AWS in Anthropic's webinar "Enterprise Transformation with Claude on AWS: Paths to Production".